**How many customer-managed keys can a Claude Enterprise organization have, and what do they cover?**

One. On Claude Enterprise, a customer-managed encryption key (CMEK), such as a Google Cloud KMS key, covers the whole organization, and only a single key can be added. Claude Platform scopes it differently: there you attach a key to a workspace.

Adding the Claude Enterprise key is a one-way action. You can't remove it from the organization, and you can't replace it with another key. Should the key be deleted, Anthropic can't recover the data it protects. Adding it also turns off or changes some features for every user in the organization.